**Fetching plugin files for review without repeating work**

Once a security inventory flags a plugin in a Claude Enterprise organization, reviewers need its files. Because the files of a version are fixed, a version reviewed earlier needs another download only if its scan result, `content_scan`, differs from what it was at that review. Fetch the served version, plus any unserved version matching a flag test by swapping in its ID. The Plugins API call is:

```
GET /v1/organizations/plugins/{plugin_id}/versions/{served_version_id}/content
```